**Q: Writing a handler for Claude API web fetch failures. Which codes cover bad input, limits and outages?**

The web fetch tool reports failures as an `error_code` inside a `web_fetch_tool_result_error`, delivered in an HTTP 200 response. Six codes cover input and operational problems:

- `invalid_tool_input`: the input was invalid, for example a malformed URL or a scheme other than HTTP(S).
- `url_too_long`: the URL is over the 250-character maximum.
- `url_not_accessible`: fetching the content failed with an HTTP error.
- `too_many_requests`: a rate limit was exceeded.
- `max_uses_exceeded`: the maximum number of web fetch uses was exceeded.
- `unavailable`: something failed internally.

Your handler should also expect four codes about permissions and content: `url_not_allowed`, `url_not_in_prior_context`, `unsupported_content_type` and `content_too_large`.